`OTEL_LOG_RAW_API_BODIES` makes Claude Code log raw Anthropic Messages API request and response bodies in its OpenTelemetry export, which is off by default. Set it in your shell, user settings or managed settings; project and local settings are ignored for this variable. The bodies can contain the full conversation history: the system prompt, every prior user and assistant turn, and tool results. Enabling it implies consent to everything the other `OTEL_LOG_*` content flags would reveal. Claude's extended-thinking content is always redacted from the bodies, regardless of other settings.